Pasted from an old wiki page, the database connection string for a ski resort's guest-messaging agent contains both an `ssl` parameter and `channel_binding=require`. The login uses a token. Before the developer upgrades self-hosted Claude Managed Agents, both parts have to change, because the new server starts only if its strings meet two rules that apply whichever release the upgrade begins from.

For TLS, the string must use the `sslmode` parameter instead of `ssl`.

For channel binding, `channel_binding=require` must be deleted if the login uses a token or any other method besides a SCRAM password. Since this login is token-based, the developer removes it. A string whose login does use a SCRAM password isn't covered by that deletion rule.

She repeats the check for each connection string in the database settings, changing only the new release's files.